# Runbook: first day with a team's shared MCP servers in Claude Code

A repository can ship a `.mcp.json` file at its root that defines Model Context Protocol (MCP) servers, the sources of extra tools for Claude Code. Work through this list when you have pulled such a file and a server is absent or unusable.

- [ ] **Start a fresh session.** The file is read when a session starts. Any change that you pulled or made while Claude Code was open needs an exit and a restart.

- [ ] **Look for skipped entries.** A malformed entry is left out while the rest load. From your shell, run `claude mcp list`, where a parse warning identifies the offending field.

- [ ] **Undo an earlier rejection.** Claude Code may ask you to approve the project's servers. If you rejected one at that prompt, clear the project approvals and restart:

  ```bash
  claude mcp reset-project-choices
  ```

- [ ] **Run local servers by hand.** A stdio server is a program that Claude Code launches from the entry's `command` and `args` fields. When one won't connect, run that command in your terminal to see the underlying error. For the Playwright server:

  ```bash
  npx -y @playwright/mcp@latest
  ```

  A command that starts and waits for input shows that the server works, so check the syntax and location of the hand-written `.mcp.json`. A command that errors names what your machine lacks, such as Node.js or a browser.

- [ ] **Finish OAuth sign-ins.** Hosted services like Sentry, Linear, and Notion have you sign in through the browser. After a failed attempt, run `/mcp`, select the server, and choose `Authenticate` again. The terminal shows a URL that you can copy and open manually if the browser doesn't launch.